**Q: How do I remove things I've drawn in Zoom immersive mode?**

The Zoom Apps SDK Layers API has one clearing method for each kind of drawn element. `clearParticipant` takes the `participantUUID` of the person whose video should be removed. `clearImage` takes the `imageId` that came back in the `drawImage` response, so that ID needs to be kept. `clearWebView()` removes the webview overlay and takes no parameters per TypeDoc v0.16.36, as the Zoom plugin's immersive-mode guide in Anthropic's knowledge-work-plugins repository notes.

```javascript
await zoomSdk.clearParticipant({ participantUUID: 'uuid' });
await zoomSdk.clearImage({ imageId: 'id-from-drawImage-response' });
await zoomSdk.clearWebView();  // No params per TypeDoc v0.16.36
```